**Q: When did auto mode become the default in Claude Code, and did it override the permission mode I'd already picked?**

In an article dated August 7, 2026, Anthropic announced that auto mode would become the default in Claude Code, with new sessions on Pro, Max, and Team plans running in auto mode starting August 14. Auto mode is the setting in which a classifier checks each tool call in place of permission prompts. People who had chosen their own setting were handled in two ways. If you had already set a different default yourself, you might get a one-time prompt asking whether you wanted to switch to auto mode. If you had a pinned default, Anthropic said nothing would change for you.